**Turning skills on or off for the main session (Python Agent SDK)**

Enabling skills on the main session stopped requiring hand-set `allowed_tools` and `setting_sources` in Claude Agent SDK for Python 0.1.62. One option covered every case from that release: the string `"all"` enabled each discovered skill, a list enabled the skills named in it, and an empty list suppressed them all. That option is `skills` on `ClaudeAgentOptions`.

```python
options = ClaudeAgentOptions(skills=["my-skill"])  # example skill name
```

A wildcard entry such as `"plugin:*"` or `"*"` in the list began raising `ValueError` at connect time in version 0.2.129.